**The `anthropic-version` header beyond the core API**

`anthropic-version` should be sent with each request to three groups of endpoints, the same way it is across the rest of the Claude API:

- the Claude Enterprise endpoints of the Admin API (user management and spend limits)
- the Claude Enterprise Analytics API
- the Compliance API

The guides for all three began showing the header on September 1, 2026.